A diligence consultant has received only company-wide totals from a target's management and needs to know whether customers signed in different years stay and grow alike. The unit-economics skill in the private-equity plugin of Anthropic's anthropics/financial-services repository calls cohort analysis "the single most important view for revenue quality" and tells Claude to push for this data.

Claude builds a matrix with one row per annual cohort and columns for Year 0, Year 1 and onward. In the skill's sample, the 2020 cohort reads $1.0M, $1.1M, $1.2M and $1.1M for Years 0 through 3. The matrix appears both in absolute dollars and in an indexed view where Year 0 = 100%.

The skill also says to always ask for raw customer-level data if available, because aggregate metrics can hide problems. The consultant's totals are aggregate metrics of that kind.